**Ultrareview on Team and Enterprise plans**

Ultrareview, Claude Code's research preview cloud code review, has three requirements on Team and Enterprise plans:

* Claude Code v2.1.321 or later
* Access to cloud sessions
* Usage credits turned on for the organization

The version requirement changes what the command does. On a Claude Code release earlier than v2.1.321, `/code-review ultra` runs a local review in your session instead of the cloud review.